**I copied my approval hook into the plugin's `hooks` directory and left the original in the skill's frontmatter as a backup. Approvals still don't work in Auto mode in Claude Desktop. Why?**

The backup is the cause. Once the skill has started, the copy under the frontmatter `hooks` key runs in place of the plugin's copy. In Auto mode with Claude Desktop 19.9903.1 or later, a hook in the header of a skill, slash command, or sub-agent doesn't approve tool calls, so that copy's approval doesn't count.

Remove the moved hook from the skill's header. If the original also denies or asks, split it first, so that only the approving part leaves the header.